# Supporting older Claude Code versions in a mod: four thresholds

A mod is a plugin whose hooks run inside Claude Code, and some of its limits depend on the version the user runs. Before choosing a minimum version, compare these four cases.

| Feature | Threshold | From that version | On earlier versions |
| :- | :- | :- | :- |
| Long `drop` or `config.set` `deny` reason | v2.1.292 | End is cut, decision applies | The hook fails |
| Partial reads with `$.fs.read` | v2.1.326 | `offset` and `length` accepted | 4 MiB for one file |
| `ui.key` event | v2.1.333 | Available | Not available |
| `.catch` handler time | v2.1.339 | 15 seconds | 1 second |

**Reasons.** The ceiling is 4,096 characters on every version, and only the consequence differs. A mod that trims its own reasons to that length gets its drop or deny applied on both sides of v2.1.292.

**Files.** Both `$.fs.read` and `$.fs.write` are limited to 4 MiB for one file. To read something larger, require v2.1.326 and call `$.fs.read(path, { offset, length })`, giving both numbers in bytes.

**Keys.** A mod that hooks `ui.key` needs v2.1.333 or later. The budget is 50 milliseconds for one key press, shared by all `ui.key` hooks, and calls to the mods API (the `$` methods) count toward it.

**`.catch` handlers.** A handler that takes 3 seconds fits on v2.1.339 or later and overruns on anything older. Keep it within 1 second if the mod has to run on both.